**My federated job uploads files and starts Managed Agents sessions. One scope or several?**

One is enough: set `oauth_scope` to `workspace:developer` on the Workload Identity Federation rule. The scope decides which endpoints the minted token can call, and this one grants all non-administrative Claude API endpoints in the rule's workspace:

- Messages, including streaming and token counting
- Models
- Managed Agents and their sessions
- Files
- Skills

That is the same access a workspace API key in the same workspace has. Two limits follow from the definition: the grant covers the rule's workspace, and it excludes administrative endpoints. The narrower `workspace:inference` scope wouldn't work for your job, since it is meant for workloads that never need to manage Files, Skills, or other resources.